# How to Prepare for HD Video in the Zoom Video SDK for Web

This procedure follows the web reference in the partner-built Zoom plugin for Claude (repository anthropics/knowledge-work-plugins). Its rule is to always check whether HD is supported before enabling it.

**Step 1: Consider WebRTC mode at initialization.** WebRTC mode is switched on by adding `webrtc: true` to the options passed to `client.init`. According to the plugin's reference, the mode gives direct peer-to-peer streaming, HD video up to 1080p, and better performance for direct streaming.

```javascript
await client.init('en-US', 'Global', {
  patchJsMedia: true,
  webrtc: true
});
```

**Step 2: Ask the media stream what it can do.** After joining the session, get the stream and call two methods. `isSupportHDVideo()` reports whether 720p is supported. `getVideoMaxQuality()` returns the ceiling as a value of the VideoQuality enum.

```javascript
await client.join(topic, signature, userName, password);
const stream = client.getMediaStream();

const hdSupported = stream.isSupportHDVideo();
const maxQuality = stream.getVideoMaxQuality();
```

| Enum value | Resolution |
|---|---|
| 0 | 90P |
| 1 | 180P |
| 2 | 360P |
| 3 | 720P |
| 4 | 1080P |

A returned value of 2 therefore means that the maximum is 360P, and a value of 4 means 1080P.

**Step 3: Confirm SharedArrayBuffer.** The SDK requires SharedArrayBuffer for HD. If the browser does not offer it, the remedy is to enable COOP/COEP headers.

```javascript
const sabAvailable = typeof SharedArrayBuffer === 'function';
if (!sabAvailable) {
  console.warn('HD requires SharedArrayBuffer - enable COOP/COEP headers');
}
```